`127.0.0.0/8`, the loopback range, is absent from the default dial list of the MCP tunnel proxy on Claude Platform (research preview). That default covers only the RFC1918 private ranges `10.0.0.0/8`, `172.16.0.0/12` and `192.168.0.0/16`. You can permit loopback by listing it in `upstream.allowed_ips`, strictly for local testing. Because that setting replaces the default, also list the private ranges that your other upstream MCP servers rely on.